**Lift status loads, trail maps do not**

A ski resort's conditions bot reads `lifts.example.com` without trouble, but it cannot open `trails.example.com` or the resort's main site. The developer listed only the lift host and wonders whether capital letters in the links are to blame.

Capitals are not the cause, because Claude Managed Agents (beta header `managed-agents-2026-04-01`) compares hostnames without regard to case. The cause is direction. An entry in the `allowed_domains` or `blocked_domains` list of `web_search` or `web_fetch` matches its own host and all of that host's subdomains. It does not reach up to the parent or across to siblings: `example.com` covers `docs.example.com`, while `docs.example.com` covers neither `example.com` nor `api.example.com`.

Listing the parent opens the main site, the lift host and the trail host together:

```python
{"name": "web_fetch", "allowed_domains": ["example.com"]}
```

To stay narrower, list `lifts.example.com` and `trails.example.com` individually.